Physical-therapy practices use an intake-form assistant built on the Claude API, and the forms hold patients' health details. Several practices didn't pass the vendor's eligibility check, so an engineer plans to route their forms with all the other non-qualifying traffic.

Normally an organization admin turns on 30-day retention for the workspace that serves end customers who aren't eligible for zero data retention (ZDR), and their requests go there. Protected health information (PHI) can be an exception. If the vendor's Business Associate Agreement (BAA) covers PHI only when ZDR is used, PHI must not pass through a workspace with 30-day retention.

The engineer should read the BAA first. To use PHI with a model that requires 30-day retention, the vendor asks its Anthropic account team about a separate HIPAA-ready organization. No PHI goes there until the account team confirms that it's ready.